Amara, a founding engineer at a three-person startup, has already defined a Workspace in Terraform and now wants to put her co-founder in charge of it without pasting the Workspace's identifier by hand. The documented example for the `anthropic_workspace_member` resource, part of the public beta Anthropic Terraform provider, shows this arrangement:

```terraform
resource "anthropic_workspace_member" "example_workspace_member" {
  workspace_id   = anthropic_workspace.example_workspace.id
  user_id        = "user_01WxYzAbCdEfGhJkMnPqRsTu"
  workspace_role = "workspace_admin"
}
```

Each line gets its value differently. `workspace_id` refers to the `id` of an `anthropic_workspace` resource named `example_workspace`, so no Workspace ID is written out. `user_id` is a literal string beginning with `user_`; the one shown is a placeholder that Amara replaces with her co-founder's User ID. `workspace_role` is set to "workspace_admin", one of the four roles the resource accepts.